Suppose a clinical note says "type 2" and the top diagnosis-code search result reads "Type 1." That result is not a match, and the same holds for any contradiction in laterality or complication status. Two moves are allowed at that point: go to the next result, or refine the query a single time, while looking at no more than the top few results. The code to accept is the first one whose description agrees with the note. Claude is given this procedure for `search_codes` by the icd10-cm-skill in anthropics/healthcare.